One bad request and one broken results stream are separate problems in a Go program that reads Claude Message Batches API output, and checking for only one hides the other. The bad request shows up inside the loop as an `anthropic.MessageBatchErroredResult`, where `r.Error.Error.Type` and `r.Error.Error.Message` describe it. With the Anthropic Go SDK, the broken stream is caught once the loop exits, by calling `stream.Err()`.

```go
defer stream.Close() // stream comes from client.Messages.Batches.ResultsStreaming
for stream.Next() {
    if r, ok := stream.Current().Result.AsAny().(anthropic.MessageBatchErroredResult); ok {
        fmt.Println(r.Error.Error.Type, r.Error.Error.Message)
    }
}
if err := stream.Err(); err != nil {
    log.Fatal(err)
}
```